When an owner cannot remember what was agreed, they need a record that has not been rewritten. Anthropic's crm-autopilot skill (Small Business plugin) therefore has Claude only add rows to the log and never change past ones. Each row is dated by when the event occurred rather than when it was entered, is typed as email, call, meeting or note, names the Contact and Deal, gives a Summary of three to five lines, and marks Next step set as yes or no. This log is the Activity tab of the skill's lightweight CRM.